**I came across Celigo in the Claude marketplace. What is that connector for?**

The Celigo connector, listed in the Claude marketplace on claude.com, is for building and managing automations across hundreds of apps from Claude. Its tagline reads "Build and manage automations across hundreds of apps." The connector is tied to integrator.io, Celigo's automation platform, and it gives Claude a set of named tools for working with that platform. Among those tools are list_flows, list_connections, list_flow_errors and install_template. The listing page carries an "Add to Claude" link that opens in a new tab.